# Claude Science and its interactive viewers

Claude Science used to be a standalone desktop app. That app has closed, and Claude Science is now something a person turns on in Claude. Former users of the app can bring their work over at claude.ai/move-claude-science.

Inside Claude, scientific results can be explored through interactive viewers, which appear beside the chat. Viewers cover single-cell maps, gene expression, proteins, molecules, genome tracks and animations, and the user can ask Claude about what they see. The pattern for opening one is the same across result types: add Claude Science, open a chat on a computer, and select a result in Claude's answer.

What the user asks for determines which viewer appears. Three common starting points are these.

**Single-cell data.** The user attaches a dataset, for instance an `.h5ad` file, and asks which cell types it holds. Claude's answer includes a map of the cells. Every dot stands for one cell, colored and labeled by cell type, and tabs above the map switch the coloring to something else, such as gene or sample.

**Differences between groups.** The user attaches counts or test results and asks Claude which genes or pathways differ between the groups. Proteins are compared in the same manner.

**Structures, molecules and sequences.** Here the user asks Claude for a file: a structure, a molecule, an alignment or a genome file. A request can be as short as "Get the structure of human hemoglobin as a PDB file."

In the first two cases the user supplies the data, and in the third the user can simply request the file from Claude.